**Worked example: one call to `map_query_to_reference`**

The scArches guide in the bio-research plugin's scvi-tools skill wraps reference mapping in a function, `map_query_to_reference(adata_query, reference_model_path, model_type="scanvi", max_epochs=100, confidence_threshold=0.5)`. Suppose a researcher has a query AnnData with raw counts and a saved scANVI reference, and runs the guide's usage example:

```python
adata_mapped, model = map_query_to_reference(
    adata_query,
    "reference_scanvi_model/",
    model_type="scanvi"
)
```

Since `max_epochs` and `confidence_threshold` are not given, they stay at 100 and 0.5. The function loads the reference with the SCANVI class, then works on a copy of the query restricted to the reference's genes:

```python
adata_query = adata_query.copy()
adata_query = adata_query[:, reference_model.adata.var_names].copy()
adata_query.layers["counts"] = adata_query.X.copy()
```

After `prepare_query_anndata` and `load_query_data`, the query model is fine-tuned with `plan_kwargs={"weight_decay": 0.0}`. Its latent representation goes into `obsm["X_scANVI"]`, and the prediction columns follow:

```python
adata_query.obs["predicted_cell_type"] = query_model.predict()
soft = query_model.predict(soft=True)
adata_query.obs["prediction_confidence"] = soft.max(axis=1)
adata_query.obs["confident"] = adata_query.obs["prediction_confidence"] >= confidence_threshold
```

A cell whose top soft prediction is exactly 0.5 is marked `confident`, because the test is "greater than or equal to". One scoring 0.4 is not. The function finishes by computing neighbors on `X_scANVI` and a UMAP, and returns the mapped data together with the query model.

Had the researcher passed `model_type="scvi"`, the other accepted value, the SCVI class would handle loading and mapping, the embedding would be stored in `obsm["X_scVI"]`, and none of the three prediction columns would be created.